"Every derived field carries its provenance" is the sixth rule for handoff contracts in the Claude for Manufacturing plugin (GitHub repository anthropics/claude-plugins-official). Handoff contracts are the data shapes that pass from a producing skill to a consuming skill. A derived field is any value that the producer worked out rather than read directly. Under this rule, such a field records where it came from: which file, which page, which record or which prior job.